**New to security. Why would a defender do "offensive testing"? It sounds like the attacker's job.**

Offensive testing means attacking your own systems the way an adversary would, so that you find the exploitable paths first. The method resembles an attacker's, but the target is your own environment and the purpose is defensive. Anthropic gave this definition in its May 21, 2026 article on partners using Claude Opus for cybersecurity, where continuous offensive testing at production scale was one of three areas of partner work. The examples it listed were Wiz Red Agent, Palo Alto Networks' Unit 42 Frontier AI Defense, and CrowdStrike's Frontier AI Readiness and Resilience Service, all of which use Opus.